New to a regional furniture retailer, a payroll clerk is told to "check with Sam" about a timesheet. The company has several people called Sam, and she knows only that this one works in the warehouse department.

The `colleague-lookup` skill in the RingCentral plugin for Claude is built for finding a person from partial information. It looks up a colleague by name, department, job title or phone number. It searches two places: the company directory and the personal contacts of the authenticated RingEX Phone user, that is, the signed-in person. When more than one match turns up, the skill disambiguates between them. The clerk can search by the name Sam or by the warehouse department, and a phone number or job title would serve as a starting point too.